**Q: Which TestChimp MCP tools let Claude create things or look up test results and issues?**

The Claude marketplace listing for TestChimp MCP, a QA platform for coding agents, includes three tools whose names begin with "create": `create-issue`, `create-test-scenario` and `create-user-story`. Its tool list also has `get-issue-details`, `fetch-execution-report`, `get-execution-history`, `get-api-operation-detail` and `compare-perf-to-baseline`. The listing gives these tools by name only, without parameters or individual descriptions. They are part of a longer list that also has tools named for environments, configuration, bots and meetings, such as `get-eaas-config` and `get-bot-profile`.